An analytics dashboard for a hotel concierge bot needs past conversations as input. The engineer building it knows that records of Claude traffic already land in a bucket the company owns, and she hopes to parse those objects and avoid writing a logger.

The bucket belongs to Enterprise Frontier Safeguards (EFS), the beta Zero Data Retention option for eligible organizations on Claude's most capable models. What it receives is Sealed Safety Data: prompts, responses and model reasoning, all encrypted in Anthropic's format. Owning the bucket doesn't make that data legible. The customer's team can't read Sealed Safety Data, even though it sits in the customer's cloud account.

Her dashboard can't use the bucket as a data source. If she wants guest questions and Claude's replies for charts, the concierge application has to record them itself.